**Three betas are on our roadmap: signing in with Claude, linked billing and workload authorization grants. Which ones work in an organization on Claude Platform on AWS?**

None of the three is currently available on Claude Platform on AWS. For signing in with Claude (beta), there is a route: create the app in an organization on the first-party Claude API instead of in your organization on Claude Platform on AWS. Linked billing (beta) and workload authorization grants (beta) are both unavailable on the platform.

The gap can be surprising, because most new features and beta headers reach Claude Platform on AWS without a separate integration step, and you normally enable a beta by passing the standard `anthropic-beta` header. These three betas are exceptions to that pattern.